For two weeks, paralegal Hannah Whitlock has been pasting one file at a time into a chat, collecting a short summary of each, and copying the summaries into a spreadsheet. She now has thirty tidy paragraphs about a franchise dispute and still cannot tell her supervising attorney whether the late deliveries followed any pattern.

Her method hides the answer, because each summary sees only one file. Claude can do more when it is given the discovery documents as a set: it can identify patterns across the entire record instead of merely summarizing individual files.

Hannah should provide Claude with the whole collection, including contracts, amendments, email threads and invoices, and then ask a question that spans it, such as how missed milestones line up with the explanations given in emails. She then confirms the dates and citations in Claude's answer against the discovery index.